Conformance and cross-host interoperability is a headline workstream of the MCP Apps Working Group, which oversees the official extension for interactive user interfaces over the Model Context Protocol (MCP). It covers three things: an official validator, public platform tests, and compatibility reporting. The group's charter (initial version 2026-05-21) shows its status as In Progress and its champion as @idosal.